**Phase 1 of the earnings-preview-single skill: Company Profile & Setup**

The `earnings-preview-single` skill belongs to the S&P Global plugin in the anthropics/financial-services GitHub repository and produces an equity research earnings preview for one company. Its first phase, Company Profile & Setup, tells Claude to parse a single ticker from `$ARGUMENTS`, strip whitespace, and create a working directory:

```
mkdir -p /tmp/earnings-preview
```

Claude then calls `get_latest()` to establish the current reporting period, `get_info_from_identifiers` for market cap and industry, `get_company_summary_from_identifiers` for the business description, and `get_next_earnings_from_identifiers` for the upcoming earnings date and fiscal quarter name.